**Fixing an unwritable directory before reinstalling Claude Code**

Suppose a Claude Code install on macOS or Linux fails and the error points to a path inside `~/.cache/claude`, or a check shows that one install directory can't be written. Take ownership of the whole set of directories rather than only the one that failed, and afterward run the install command once more.

```bash
sudo mkdir -p ~/.claude/downloads ~/.local/bin ~/.local/share/claude ~/.local/state/claude ~/.cache/claude
sudo chown -h $(whoami) ~/.claude ~/.local ~/.local/bin ~/.local/share ~/.local/state ~/.cache
sudo chown -R $(whoami) ~/.claude/downloads ~/.local/share/claude ~/.local/state/claude ~/.cache/claude
```

Parent directories and `~/.local/bin` are handled by `chown -h`; the install directories and everything in them are handled by `chown -R`.